**Q: My team tracks partners in Crossbeam. If we hook it up to Claude, can Claude actually see that data, or do I have to paste it in myself?**

You don't have to paste it. According to the Crossbeam listing in the Claude marketplace, the Crossbeam MCP Server gives Claude secure access to your partner and account data. The listing names three things Claude can then surface right in the chat: overlaps, partner activity and warm paths. So after connecting, you could ask Claude in conversation about overlaps or recent partner activity, and the answer would come from your Crossbeam data through that server. The word "securely" is the listing's own description of how the access works.